**Email tasks that need understanding**

Judging how urgent or important a message is, reading its sentiment, working out its intent or category, pulling structured data from its body, and making nuanced calls from context all depend on what an email means. In Anthropic's email-agent demo (part of the claude-agent-sdk-demos repository), listeners that do any of these, or any other logic that involves "understanding" the content, are meant to hand the work to AI. The guidance is set by the demo's listener-creator skill, and the method for it is `context.callAgent()`.